**OAuth with `--load-connections`**

`--load-connections`, which opens several independent HTTP or SSE sessions in an MCP Inspector load run, signs in only through the first connection. The additional connections borrow that connection's OAuth token and never begin a sign-in themselves. One hazard applies to servers that rotate refresh tokens: if two connections try to refresh an expired token at the same moment, a refresh can be lost, and the loss appears as call errors.